Store openings and closings keep a bakery franchise's Slack channels in flux. Its admin panel remembers which Claude configuration was attached where, and a few of those remembered links now come back as not found.

Those links are Bundle targets in the Claude Tag API, the beta through which Claude Enterprise organizations manage Claude Tag in Slack. Attaching a Claude Tag Bundle yields a target, which names a channel or workspace. Its `id` starts with `btgt_` and fills `{target_id}` in paths. A valid target ID returns `404` in three cases:

1. The target belongs to another Bundle.
2. It was detached.
3. It names a channel or workspace that isn't set up in Claude Tag anymore.

The panel should save each `btgt_` ID beside its Bundle's `capp_` ID, which rules out the first case.